Each time Lena, a data analyst at a city library, wants a fresh made-up input for her book-recommendation prompt, she copies instructions into a chat window and pastes the answer back into her script. The helper `get_test_data(prompt_template, examples, custom_planning=None)` in the Claude Cookbook notebook "Generate synthetic test data for your prompt template" does this in one call with the Anthropic Python SDK. It builds the test-case request with `format_prompt_template_for_synth_evals`, sends it as a single user message, and returns Claude's text. The core steps:

```python
CLIENT = anthropic.Anthropic()
MODEL_NAME = "claude-sonnet-5-5"

synth_eval_prompt_ready = format_prompt_template_for_synth_evals(prompt_template, examples)
messages = [{"role": "user", "content": synth_eval_prompt_ready}]
response = CLIENT.messages.create(
    max_tokens=8000,
    messages=messages,
    model=MODEL_NAME,
)
message = next(block.text for block in response.content if block.type == "text")
```

Lena passes an empty list for `examples` when she has none.